**Q: What is a Claude Code mod made of? I'd like to know the smallest set of files before I try writing one.**

A mod is a plugin whose code registers event handlers, called hooks. Claude Code runs a hook when its event happens, such as when Claude calls a tool or when the spinner is drawn. A small mod has three files:

```text
first-mod/
├── .claude-plugin/
│   └── plugin.json
└── hooks/
    ├── hooks.json
    └── register.js
```

`plugin.json` is the plugin's manifest. `hooks.json` points to your code file. `register.js` is your code, known as the hooks module, and it tells Claude Code which events to run your functions on. These hooks are functions that run inside Claude Code, unlike the settings hooks you configure in a settings file.